**Q: DeBank 401 or 429 during TRES balance validation. What gets shown?**

A: The `tres-asset-balance-validation` skill in the TRES Finance plugin for Claude Code, which checks TRES wallet balances against DeBank, defines a message for each of these DeBank API errors. On a `401` error it tells Claude to display "Invalid API key" in the artifact. On a `429` error it tells Claude to display "Rate limited — reload in 60s". The key in question is the DeBank API key that the skill lists as a prerequisite, alongside TRES Finance access and at least one EVM wallet; the skill notes that a free key is available at cloud.debank.com.